**Practice questions: thinking blocks across turns on Claude Haiku 4.5**

Claude Haiku 4.5 on the Claude API, under its default behavior, retains thinking blocks (the reasoning Claude returns with a response) only for the turn in progress. Use this request for the questions below. A cache breakpoint marks how far the prompt is cached.

```text
User:      What's the weather in Paris?
Assistant: [thinking 1] [tool_use]
User:      [tool_result, cache breakpoint]
Assistant: [thinking 2] [text]
User:      [text, cache breakpoint]
```

**1. Two user messages follow the question. Which one causes stripping?**

The final one does. It's plain text, and stripping starts when the user message is anything other than a tool result. The `tool_result` message in the third line didn't remove `[thinking 1]` when it was sent.

**2. Write out what the API processes.**

```text
User:      What's the weather in Paris?
Assistant: [tool_use]
User:      [tool_result, cache breakpoint]
Assistant: [text]
User:      [text, cache breakpoint]
```

**3. Does the weather lookup disappear with the reasoning?**

It doesn't. Only thinking is removed. The `tool_use` block, the `tool_result` and the text remain where they were, and the API treats the conversation as one that never contained `[thinking 1]` or `[thinking 2]`.

**4. Where does the message cache stop matching?**

At `[thinking 1]`. A non-tool-result message takes out every prior thinking block, and the miss runs forward from the first one removed.

**5. Would Claude Haiku 5.5 do the same?**

Not by default. Claude Haiku 5.5 keeps thinking from all earlier turns, which allows cache hits across the conversation and uses more of the context window. Claude Sonnet 4.5, Claude Opus 4.1, Claude Opus 4 and Claude Sonnet 4 strip as Claude Haiku 4.5 does, on platforms that still serve them.